A team that has just signed up for Claude Platform on AWS might look for its limits in AWS quota systems, but Anthropic handles rate limits itself. The team's organization is placed on the Start tier, as every new organization is. If the team plans to increase token usage on a model quickly, it should also expect a cap on the pace of that growth, known as ramp limits.